**Four mistaken assumptions about the claude-api skill's eval report**

The claude-api skill builds a report from eval *variants*, the directories that each hold the results for one version of a Claude app. These assumptions about it are wrong.

**"A directory name such as `v1-better-prompt` helps readers."** It removes the variant from the report. The report builder reads directories named exactly `baseline` or `v<N>` (`v1`, `v2` and so on). It skips `v1-better-prompt`, `variant_a` and every other non-matching name, and it prints no warning. When a variant fails to appear, look at its directory name before anything else.

**"Then variants cannot have readable names."** They can. For a non-baseline variant, the report takes its one-line description from the first line of `change.md` that is not a heading. Keep the directory as `v1` and write the friendly name on that line.

**"My first eval is unfinished until it has a `change.md`."** An eval from `/claude-api build-eval` that contains only `baseline` needs just what the runner writes: `results.jsonl` and the `traces/` directory. `change.md`, `change.patch` and the before/after snapshots begin to matter when a `v1/` directory appears, whether you create it or `/claude-api hillclimb` does.

**"The report built cleanly, so nothing is missing."** A clean build says nothing about the change files. If a non-baseline variant has no `change.md`, `change.patch` or snapshots, the builder finishes without an error and produces a report whose Harness Changes panel, the part that shows what was edited and why, is empty. Open that panel after adding a variant to confirm that it has content.